# Six mistaken beliefs about Managed Agents memory stores

Memory stores (beta) let a Claude Managed Agents agent keep text documents across sessions. Each belief below is wrong.

**"Anything saved under `/mnt/memory/` is remembered."** That parent directory is mounted read-only, so writes there fail unless they land under a store's own mount path. Those writes, made with the standard agent toolset, persist and stay in sync across sessions sharing the store. Self-hosted sandboxes use a worker-synced local copy, so changes travel only at a sync. (Amazon Bedrock mounts no directory; service-run memory tools take its place.)

**"I must tell the agent where its memory is."** The system prompt automatically gains a short note per mount: display name, mount path, access mode, the store's `description`, and any `instructions`.

**"There are special memory events to subscribe to."** Reads and writes show up in the event stream as regular `agent.tool_use` and `agent.tool_result` events from whichever tool touched the mount.

**"Self-hosted sessions need different attachment code."** They attach stores just as cloud sessions do, though `memory_store` is the sole resource type they accept. Two platforms are exceptions: on Claude Platform on AWS and Claude Models on Google Cloud (Anthropic managed), self-hosted sessions can't use memory stores.

**"`path_prefix` is plain string matching."** On `GET /v1/memory_stores/{memory_store_id}/memories`, it selects one directory, needs a trailing `/`, and compares full segments. `path_prefix=/notes/` finds `/notes/todo.md` and skips `/notes-archive/todo.md`.

**"`depth` takes any number of levels."** On the same endpoint, `1` gives the immediate children of the prefix, while `0` or no value gives everything beneath it. Anything else is answered with a `400` error.